To stay light on a shared server, a shipping insurer's migration script fetches one page of Claude session listings per hour and downloads each transcript before moving on. A full pass takes three days and never throws an error.

The absence of errors is misleading. A walk through the Compliance API's local session list (`GET /v1/compliance/apps/sessions/local`, Claude Enterprise) should finish within 24 hours of its start. The API still accepts an older cursor, meaning the `next_page` token passed back as `page`, but evaluates it afresh against the current retention boundary. Sessions whose oldest retained activity is close to aging out of the retention period can be skipped as a result.

One remedy is to page through the metadata first with `limit` at its maximum of 500, saving the IDs, and fetch transcripts afterward. Another is to split the job into `created_at` windows that each finish inside a day.